A site reliability engineer maintains a status page for her company's Claude deployment. One light turns green to say that prompts are being inspected, and it is wired to a single true-or-false value. A teammate doubts that the light means what it claims.

The teammate is right. The value is `inference_hooks_enabled`, returned by the Compliance API endpoint `GET /v1/compliance/organizations/{organization_id}/settings`. It matches the admin setting "Allow for your organization", under "Inference hooks", and it reports only whether Inference hooks are allowed for the organization. Being allowed is a different fact from prompts being inspected.

To see whether prompts are inspected, the engineer has to check `inference_hooks_configuration`. She relabels the existing light "Inference hooks allowed" and drives the inspection light from `inference_hooks_configuration` instead, so that a true Boolean is no longer read as proof of inspection.